**Q: I've taught for twenty years and I'm not technical. I assume AI fluency means learning a whole new skill set from scratch?**

No, much of it builds on what you already do. Claude Academy's AI Fluency for K-12 Educators course teaches the 4D Framework (Delegation, Description, Discernment and Diligence) and ties two of its competencies directly to classroom practice.

Description, communicating effectively with AI systems, is very similar to lesson planning: in both you define outputs, steps and success criteria. Discernment, critically evaluating AI's work, is very similar to evaluating student work and curriculum materials. These skills transfer directly, with AI as a new collaborator. The course also asks you to reflect on which of the 4Ds comes most naturally to you and which will take the most intention with AI.